Drivers ask a parking-garage app how many spaces are free, and the developer wants to know on which side of the exchange each function call is counted. Claude asks for the lookup with a `tool_use` content block such as this one:

```json
{
  "type": "tool_use",
  "id": "toolu_01A09q90qw90lq917835lq9",
  "name": "get_free_spaces",
  "input": { "garage": "Harbor Street" }
}
```

The app runs the lookup and returns the number in a `tool_result` content block in a second request.

On the Claude API, `tool_use` blocks add tokens in both places they appear: in responses and in requests. `tool_result` blocks add tokens in requests. The developer's estimate therefore needs a line for the call in the response, a line for any `tool_use` block sent in a request, and a line for the garage data. Returning a single count adds fewer tokens than returning a full floor-by-floor dump.